Seeing "Your organization has reached its extra usage spend limit, so I couldn't finish this turn." from Claude in Slack tells you which cap ended the turn. The message can appear in a channel or in a direct message. Although it contains the words "spend limit", Claude Tag posts it when the cap isn't a Claude Tag spend limit. What usage hit in this case is the organization extra usage limit.